**`claude auth login` with a pasted OAuth code**

`claude auth login` is Claude Code's login command, and its OAuth flow involves a browser callback to localhost. Version 2.1.126 (May 1, 2026) changed the command to accept the OAuth code pasted into the terminal when that callback can't reach localhost. The environments named for this case were WSL2, SSH sessions and containers.

```
claude auth login
```